**Getting a cited go/no-go vendor memo from Claude**

To end up with a memo that gives a decision on a vendor, assigns owners to mitigations and backs each finding with a citation, three sentences are enough in Claude Cowork. With the vendor's files and the risk framework in the working folder, paste in: "Score this vendor's SOC 2, security questionnaire, DPA, and MSA against our risk framework. Write the review memo with a clear go or no-go and the required mitigations with owners. Cite the source document and section for every finding." That text is the suggested vendor risk review prompt.